`/mrr-report` is a command in the Windsor.ai for Finance plugin for Claude. It reports monthly recurring revenue (MRR), together with new, expansion, contraction and churned MRR, and active subscriptions. The figures come from Stripe or Chargebee.

```
/mrr-report
```